**One video stream, possibly several shares**

Each user in the Zoom Video SDK for Windows has a single video stream, so the user object is enough to reach it:

```cpp
IZoomVideoSDKCanvas* canvas = user->GetVideoCanvas();
```

Screen sharing follows a different rule, as the Zoom plugin's `video-sdk/windows` skill explains. With multi-share, one user can have multiple share actions, so the application works with an object tied to a specific share stream instead of the user. That object carries the share status, the share type and the rendering interfaces, and it is delivered through the `onUserShareStatusChanged` callback as an `IZoomVideoSDKShareAction*`.